# Decision guide: who may ask AI Companion questions in a Zoom meeting

AI Query lets people in a Zoom meeting ask AI Companion about the meeting's content. In the Zoom Meeting SDK for Windows, a `MeetingAICompanionQuerySettingOptions` value sets who can ask. The partner-built Zoom plugin's example in anthropics/knowledge-work-plugins describes three of the values and notes that there are other settings to handle.

| If the host wants this | Value to choose |
|---|---|
| All can ask about discussions since the AI started | `MeetingAICompanionQuerySettingOptions_WhenQueryStarted` |
| Participants can ask about discussions since they joined | `MeetingAICompanionQuerySettingOptions_WhenParticipantsJoin` |
| Only the host can ask questions | `MeetingAICompanionQuerySettingOptions_OnlyHost` |

**Is this user able to change the setting?** The change is host-only. Ask the query helper (`IMeetingAICompanionQueryHelper`) first, and proceed only when the call returns `SDKERR_SUCCESS` and the flag comes back true.

```cpp
bool canChange = false;
SDKError err = queryHelper->CanChangeQuerySetting(canChange);
if (err == SDKERR_SUCCESS && canChange) {
    queryHelper->ChangeQuerySettings(
        MeetingAICompanionQuerySettingOptions_WhenParticipantsJoin);
    MeetingAICompanionQuerySettingOptions currentSetting = 
        queryHelper->GetSelectedQuerySetting();
}
```

`GetSelectedQuerySetting()` gives the value currently selected, and the `onQuerySettingChanged` callback reports a change.

**Is this user able to send a question?** `CanSendQuery()` on the `IMeetingSendQueryHandler` answers that. True leads to `SendQueryQuestion()` with a wide-string question. False leads to `RequestSendQueryPrivilege()`.

**Has the user's privilege changed?** `onSendQueryPrivilegeChanged(bool canSendQuery)` arrives with true when the user can now send questions and with false when that ability has been lost. When the attempt to get the privilege fails, the SDK calls `onFailedToRequestSendQuery(bool bTimeout)`.